**Q: What does tenant admin access in Claude for Government actually let a person do? I want to know before I hand it out.**

It opens every page in the tenant admin portal. A Claude for Government tenant administrator can:

- create organizations
- configure sign-in and provisioning
- write routing rules
- distribute seats
- set spend caps
- set tenant-wide configuration

The access also reaches into individual organizations: a tenant administrator can open any organization's admin view and act on that organization's behalf. So the person you add gets all of the portal pages and reach into every organization in the tenant. The access comes from being on the tenant administrator list, which is separate from any role the person holds inside an organization.